**Confidentiality between matters in the litigation-legal plugin**

A lawyer in private practice handles many matters, and context from one must not leak into another. The `matter-workspace` skill, part of the litigation-legal plugin in Anthropic's claude-for-legal repository, addresses this at two levels: a practice-wide flag and a per-matter label.

The flag is `Cross-matter context:`, kept in the practice-level CLAUDE.md file that holds the practice profile. Its default value is `off`. In that state, the skill says, any skill working in matter A "**never reads**" files in `matters/B/` for any other `B`. It describes this rule as the confidentiality guarantee the setting exists to provide.

Turning the flag `on` permits cross-folder reading without making it routine. Files in other matter folders may be read only on an explicit request from the user, for instance "compare our position on liability caps across the last five vendor matters". Without such a request, only the active matter is loaded.

The per-matter label is a confidentiality level recorded at intake: standard, heightened or clean-team. Heightened prompts extra care in cross-matter settings. For a heightened or clean-team matter, the `matter.md` template has a notes section explaining why the level applies, who may see the files, and whether cross-matter context is permissible even when the global flag is on.

The skill also sets limits on its own role. It does not judge whether cross-matter access is appropriate; it reads the flag and obeys. It runs no conflicts check, leaving that to the practitioner or firm, and intake captures only what the user declares. Retention is not enforced, since closing archives a matter instead of deleting it. Outputs are not auto-routed either: the skill names the active folder, and the substantive skill decides where to write.